`.claude/skills` is announced to a Claude Managed Agents (beta) agent at session start only when it sits at the root of the mounted GitHub repository. The same directory elsewhere in the tree, for instance within a package subdirectory, is left out of that announcement. Its skills aren't unreachable, though: they can still surface once the agent reads files under that subtree. A skill that the agent should know about from the start belongs in the root directory.